An opening question about an account asks CAIS's assistant, CAISey, to name both the household and the account, and to list the matches if several accounts fit. The exact wording is "Please name the household and the account you are answering about, and if more than one account matches, list them instead of answering." In Anthropic's Claude for Financial Advisors plugin, this replaces the household wording, and `ask-caisey.md` gives it as the account version of the identity request.